**Q: "Remote managed settings failed to load" in Claude Code. How do I tell why?**

Read the text in parentheses. Claude Code puts the cause there, naming what failed when it tried to fetch or apply your organization's server-managed settings. Examples include:

- `network error`
- `request timed out`
- `authentication rejected (401)`

The cause determines what to check next. For a network cause, confirm that your machine can reach `api.anthropic.com`. For an authentication cause such as the 401 rejection, run `/status` to check your sign-in. When the short cause doesn't tell you enough, `/status` or `claude doctor` gives the full diagnostic.